# Upgrade planning: Claude Code versions behind TypeScript Agent SDK message fields

The TypeScript Agent SDK bundles a Claude Code binary, and the two share a patch number: SDK v0.3.191 bundles Claude Code v2.1.191. A feature that needs a given Claude Code version therefore needs the SDK release with that patch number or a later one. Three thresholds matter for the messages below.

## Claude Code v2.1.181: credits-required rejections

`SDKRateLimitEvent` is the message a session emits on a rate limit, with details in `rate_limit_info`. From this version, `errorCode: "credits_required"` identifies a rejection caused by a claude.ai subscription running out of included usage, and buying usage credits is the only way for the session to continue. Alongside it, `canUserPurchaseCredits` tells you if the authenticated user may buy credits for the account, and `hasChargeableSavedPaymentMethod` tells you if a saved payment method is on file. Other rate-limit events carry none of the three.

## Claude Code v2.1.281: MCP prompts and reset details

`SDKCommandsChangedMessage` delivers the full command list when it changes mid-session. Starting here, it also fires when an MCP server's prompts enter or leave that list, as when a server completes its connection after session start.

`SDKConversationResetMessage` reports that a conversation was replaced, which in a `query()` call happens only through `/clear` and its aliases. This version is the minimum for its optional `user_message_uuid`, which matches the reset to the user message that carried `/clear`. The same minimum applies to `timestamp`, an ISO 8601 UTC string to show to users and not to sort messages by.

## Claude Code v2.1.295: usage credit status on warnings

When a rate-limit event warns about a plan usage limit, with `status` equal to `"allowed_warning"`, `overageEnabled` indicates whether the account has usage credits switched on.